**Still in Code Mode after the organization blocked it?**

A user may keep working in Claude Code's experimental Code Mode, with Claude writing JavaScript for tool calls, after an administrator has blocked the feature. That is expected: the block reaches a user with an open Code Mode session once that person exits or restarts Claude Code. Afterward, new sessions begin without Code Mode, and the user's Code Mode sessions can't be resumed while the block stands. The block in question is the value `0` for `CLAUDE_CODE_EXPERIMENTAL_CODE_MODE` in the organization's managed settings.